**Q: I'm shipping an MCP server in a Claude Code plugin, and I also have one in my repo's `.mcp.json`. Both call a header script by relative path. Relative to what?**

Each one resolves against a different place. Claude Code chooses where to run a `headersHelper`, the command that prints authentication headers at connection time, according to where the server was configured:

- **Plugin server:** the helper runs in the plugin's root directory.
- **Project `.mcp.json` server:** the helper runs in the project directory the server is declared in.
- **Local-scope server:** this follows the same rule, running in the project directory where it is declared.

So the plugin's relative path starts at the plugin root, and the repository's starts at the project directory. For plugin servers, Claude Code also sets `CLAUDE_PLUGIN_ROOT` to the plugin's root directory when it runs the helper.